When a Cowork scheduled task runs in the cloud, a Claude Enterprise organization can find that run through the Compliance API. The same holds if the user set the task up in the unified Claude experience. The place to look is the remote session list, part of the read-only remote session endpoints, which need a Compliance Access Key with the `read:compliance_user_data` scope.